**Fixed the MCP problem and sent a message, but still no tools. Doesn't it retry every turn?**

*Self-hosted Claude Managed Agents. The original failure was a `401`.*

Most failed MCP connections are retried on each turn, but not all of them. The server never retries some failures, so if the tools are still missing once you've fixed the cause and messaged the session, start a new session.

A `401` error calls for one more step. Give the new session a vault that holds the MCP server's credential.

The full order is to correct the connection or authentication failure, send the existing session a message, and then move to a new session if the tools haven't returned.